**Questions and Answers: Who Said What About Claude and Figma Make**

*What is Figma Make?*
It is a product from Figma, the collaborative design and development platform. Powered by Claude, it creates interactive prototypes or apps from descriptions or from existing Figma designs.

*What did Figma's design chief say about Claude Opus 4.6?*
Loredana Crisan is Chief Design Officer at Figma. In Anthropic's Figma case study she assessed that model's output this way: "Claude Opus 4.6 generates complex, interactive apps and prototypes in Figma Make with an impressive creative range."

*Is the benefit described only as faster work for individuals?*
No. Anthropic's case study holds that, in addition to raising individual productivity, Claude democratizes who can contribute to product development.

*Who at Figma spoke about broader participation?*
Alex Mullans, a product manager at the company. His words were: "Everyone across the organization can contribute more effectively to the design process."

*How does the case study describe the effect on job roles?*
It says that Figma Make is blurring the boundaries between them. Designers can now ship software, product managers can prototype, and engineers can design. The case study presents this as a change in how teams approach product development, one that goes deeper than the tools they use.

*Which claims belong to whom?*
The judgment about Claude Opus 4.6's creative range is Crisan's, and the statement about everyone contributing more effectively to design is Mullans's. The claims about democratized contribution and blurred role boundaries are made by the case study itself.